An engineering lead at a game studio tracks how much his programmers use Claude Code each month. After the studio's Team organization switches to the merged chat and Cowork setup, he starts rebuilding his spreadsheet on the guess that coding activity has been folded into the new total.

No rebuild is needed for that column. The new unified Claude experience has its own reporting line, Chat and Cowork unified, but that line takes in only chat and Cowork usage from members who have access to the experience. Other products keep their own lines. Claude Code usage is still reported under Claude Code, and Claude in Chrome usage under Claude in Chrome. The lead can keep reading the Claude Code figures where he always has, and he shouldn't look for them inside Chat and Cowork unified.